**Q: My old script starts Claude Code with `--model claude-opus-4-1`. I'm still getting Opus 4.1, aren't I?**

By default, no. A session started on the Anthropic API with a Claude Opus 4 or Opus 4.1 ID, such as `claude-opus-4-1`, runs on whichever model the `opus` alias resolves to. On the Anthropic API, that alias is listed as Opus 5.6, though an alias can give an earlier version in some cases, such as when your organization hasn't allowed the listed one. Aliases also update over time.

To confirm what a session is running on, use `/status` inside Claude Code.